**Q: My understanding is that Claude reasons once at the start and then just runs tools, unless you add a beta header. Still true for Claude Sonnet 5.5?**

That doesn't hold for Claude Sonnet 5.5. With adaptive thinking on the Claude API, this model may think before its first tool request and again after it reads tool results. This is called interleaved thinking, and no beta header is needed for it.

The Claude Cookbook single-tool weather example shows it. The first response opened with a signed thinking block and then requested the `weather` tool. Once the result came back, Claude Sonnet 5.5 produced a second signed thinking block about that result, followed by its final text answer. Both requests used these settings:

```python
thinking={"type": "adaptive", "display": "summarized"},
output_config={"effort": "xhigh"},
```

Pass the earlier thinking blocks back unchanged on each follow-up request.